**Comparison: Insight Tools and Dashboard Tools in the PostHog Connector for Claude**

The PostHog connector, offered on the Claude marketplace at claude.com with an "Add to Claude" option, connects Claude to PostHog so that people can query, analyze, and manage their PostHog insights by conversing naturally. Among the tools on its listing are six for insights and seven for dashboards. The table lines the two groups up by the action that each tool's name indicates.

| Action in the name | Insight tool | Dashboard tool |
|---|---|---|
| Create | `insight-create-from-query` | `dashboard-create` |
| Get one | `insight-get` | `dashboard-get` |
| Get all | `insights-get-all` | `dashboards-get-all` |
| Update | `insight-update` | `dashboard-update` |
| Delete | `insight-delete` | `dashboard-delete` |
| Other | `insight-query` | `dashboard-reorder-tiles`, `add-insight-to-dashboard` |

Five actions appear in both groups. In each group the "get all" tool uses a plural noun, `insights-get-all` and `dashboards-get-all`, while the other matched tools begin with the singular `insight-` or `dashboard-`.

The two create tools are worded differently. The insight version, `insight-create-from-query`, mentions a query as the starting point, whereas the dashboard version is simply `dashboard-create`.

Unmatched tools account for the difference in totals. Insights have one extra entry, `insight-query`. Dashboards have two: `dashboard-reorder-tiles` and `add-insight-to-dashboard`. The latter names both object types, and it is the only dashboard tool whose name starts with a verb.